# Undo, drop or remove: three ways to handle invalid thinking, compared

On Claude models with preserved thinking, such as `claude-sonnet-5-5`, the Claude API runs a prefix check on thinking blocks. The check compares the content ahead of a block and ignores which session or user sent it. Editing earlier content after the block was produced makes it fail, and so does leaving out or relocating a thinking block between others. The result can be a 400 error calling the block "bound to a different conversation".

| Option | Fits when | What it involves |
|---|---|---|
| Undo | The change was recent | Put back what the code changed |
| Drop | The conversation must continue with the change in it | Send `"drop_block"` with the beta header |
| Remove by hand | Requests turn thinking off, or a secret, personal data or injected text was removed | Take the thinking out yourself; the named block alone isn't enough |

**Undo** restores the validity of thinking written before the change. Anything Claude thought after the change then fails, so this option still requires removing those blocks or continuing to send `"drop_block"`.

**Drop** needs the header `anthropic-beta: thinking-binding-controls-2026-08-01` and this parameter:

```json
{"thinking": {"type": "adaptive", "block_binding": {"prefix_mismatch_behavior": "drop_block"}}}
```

It carries costs. The prompt cache is invalid starting at the first dropped block. Claude can spend additional output tokens working out reasoning that it can no longer read, and latency and output quality can be affected. Evals on the application's own workload should come before any reliance on it.

These options rescue existing conversations. The long-term fix is append-only code.